**Custom UI event interfaces in the Zoom Windows Meeting SDK**

The partner-built Zoom plugin in the anthropics/knowledge-work-plugins repository includes a Virtual Method Implementation Guide for Zoom Windows Meeting SDK v6.7.2.26830. One part of it covers Custom UI mode, which is identified by `ENABLE_CUSTOMIZED_UI_FLAG`. An app in this mode has to implement four event interfaces, and in that SDK version they add up to 13 methods. Their headers are in `SDK/x64/h/customized_ui/`.

| Interface | Methods | Header |
|---|---|---|
| `ICustomizedUIMgrEvent` | 3 | `customized_ui_mgr.h` |
| `ICustomizedVideoContainerEvent` | 6 | `customized_video_container.h` |
| `ICustomizedShareRenderEvent` | 3 | `customized_share_render.h` |
| `ICustomizedImmersiveContainerEvent` | 1 | `customized_immersive_container.h` |

The first interface deals with teardown. Each of its three methods reports that the SDK has destroyed something, and all three are always required:

```cpp
class CustomUIMgrEventListener : public ICustomizedUIMgrEvent {
public:
    void onVideoContainerDestroyed(ICustomizedVideoContainer* pContainer) override;
    void onShareRenderDestroyed(ICustomizedShareRender* pRender) override;
    void onImmersiveContainerDestroyed() override;
};
```

These callbacks fire when the SDK destroys containers on its own, for example when a meeting ends. A pointer that the app kept to such an object would then be a dangling reference, meaning that it points at something that no longer exists. The guide states the remedy as an obligation: the app must null out its pointers inside these callbacks. The first two methods pass the destroyed object as an argument, while `onImmersiveContainerDestroyed` takes no parameters.